**Who has to implement custom parameter headers in MCP**

A Model Context Protocol (MCP) server author with existing tools does not need to edit their schemas for header mirroring, because tools that carry no annotation behave as before. A client author has no such choice. Once the client implements the MCP version containing SEP-2243 (created 2026-02-04, Streamable HTTP transport), support for copying annotated tool parameters into HTTP headers is a MUST. The annotation behind this asymmetry, opt-in on the server side and mandatory on the client side, is `x-mcp-header`, placed in the JSON Schema of the property to be mirrored.